**Q: Does the creation event for an agent proxy profile show GitHub permissions? And is that one row per repo?**

It shows them, but the rows are per installation. In the Compliance API's `ccr_agent_proxy_profile_created` activity, the optional `github_access` array describes the GitHub repository access that the new Claude Code agent proxy profile grants. The array has one entry for each GitHub App installation, and the numeric `github_installation_id` in the entry says which installation the access applies to. Repositories are listed inside an entry, in fields such as `repos` and `repo_ids`.

A profile with access through two installations therefore has two entries, however many repositories each covers. When the profile grants no GitHub access, the array is empty.